# Cookbook: three `tools` entries for Claude web search in Python

Each recipe below is a value for the `tools` argument of `client.messages.create(...)` in the Anthropic Python SDK (Messages API).

**Recipe 1: basic search**

```python
tools=[{"type": "web_search_20250305", "name": "web_search"}]
```

This is the oldest of the three versions. It searches and does no filtering.

**Recipe 2: search with dynamic filtering**

```python
tools=[{"type": "web_search_20260318", "name": "web_search"}]
```

Dynamic filtering means Claude runs its own code over the results and keeps the relevant parts. It first appeared in `web_search_20260209`, and `web_search_20260318` adds response inclusion control for agentic workflows. Paired with, say, `model="claude-opus-5-6"` and `max_tokens=4096`, this one entry is complete. Leave the code execution tool out of the list, since the API supplies the code execution that the request needs.

**Recipe 3: a newer version with filtering off**

```python
tools=[{
    "type": "web_search_20260209",
    "name": "web_search",
    "allowed_callers": ["direct"],
}]
```

Two situations call for this form:

1. **The model has no programmatic tool calling support.** With `web_search_20260209` or later, such a model requires `["direct"]`. Omit it and the API answers with a 400 error whose message says to set it.
2. **Dynamic filtering stands in the way of data retention eligibility.** Web search is eligible for Zero Data Retention (ZDR), with restrictions for Covered Models. Because they use dynamic filtering, `web_search_20260209` and later versions are by default not eligible for Legacy ZDR, EFS ZDR or HIPAA readiness. Setting `"allowed_callers": ["direct"]` is how dynamic filtering is turned off.